An associate provost planning an AI rollout asks where the real obstacles will be. In Anthropic's case study, Syracuse University's Claude rollout met two. On the adoption side, the university had to convince faculty that AI belonged in the classroom. On the data side, it had to prepare decades of institutional information so Claude could actually work with it. The teaching problem behind the effort was described by Jeff Rubin, Syracuse's Senior Vice President and Chief Digital Officer, who had taught there for 30 years. In the lecture model, largely unchanged for over a century, a professor lectures, students take notes, and assessments measure learning. Rubin said the difficulty is always reaching every student where they are, since some find the content too fast and some too slow: "You can't individualize it."